**Exposed secrets and pings: two security checks for 0.20.0**

Exposed secrets and unblocked pings are both on the security checklist for upgrading self-hosted Claude Managed Agents to 0.20.0. Earlier releases could expose secrets, so check which of yours to replace. The ping item applies to Kubernetes: some network plugins let pings bypass network policies, which means sandboxes might be able to send data out in them. Check that pings are blocked in your cluster.